# Code Review: The Description of a CSV Analysis Skill

This review covers the `description` field in the `SKILL.md` frontmatter of an Agent Skills skill that analyzes CSV files.

**Submitted version**

```yaml
name: csv-analysis
description: This skill loads rows into memory and runs its analysis scripts over each column.
```

**Comment 1: address the agent.** The text opens with "This skill" and then reports what it does. The reader is an agent choosing whether to act, so the description should tell it when to act. Imperative wording such as "Use this skill when..." works better than "This skill does...".

**Comment 2: describe the user's goal.** Loading rows and running scripts are internal mechanics. An agent compares the description with what the user asked for, and users ask for results such as a chart or a summary. The wording should name what the user is trying to achieve.

**Comment 3: be pushier.** No situations are listed. A description should lean toward being pushy and spell out the contexts where the skill applies. That includes requests in which the user never names the domain, which a clause like "even if they don't explicitly mention 'CSV' or 'analysis'" covers.

**Comment 4: watch the length while expanding.** The target is somewhere between a few sentences and a short paragraph. That size covers the skill's scope without bloating the agent's context when many skills are available. The Agent Skills specification also sets a hard maximum of 1024 characters.

**Revised version**

```yaml
name: csv-analysis
description: Use this skill when the user wants to analyze tabular data in a CSV file, summarize it, or make a chart from it. Use it when someone has a data file and wants to explore or visualize it, even if they don't explicitly mention 'CSV' or 'analysis.'
```